Leaving a Claude Team or Enterprise organization can cut off access to the artifact links in a member's personal data export, because the export carries owned artifacts as links. What the member does receive is their own chats along with those links. Uploaded file contents are excluded, and a separate folder for Claude Meetings (beta) is not yet provided. Members can run this export only after an owner has turned it on.